**Troubleshooting: Chat and Cowork totals fell after turning on the unified Claude experience**

**Applies to:** Claude Enterprise organizations using the new unified Claude experience, which combines chat and Cowork and appears in admin settings as Chat and Cowork unified.

**Symptom:** Spend, token, or message totals for Chat and Cowork shrink as more members gain access, although nobody appears to be working less.

**Cause:** The usage was refiled. For a member with access, chats, cloud sessions, and Cowork desktop app activity are reported under Chat and Cowork unified rather than Chat or Cowork. Counting and billing have not changed, and other products, Claude Code and Claude in Chrome among them, are still reported separately.

**Fix:**

1. Add Chat and Cowork unified to any sum of spend, tokens, or messages for Chat and Cowork.
2. In the Cost and Usage API, include the product value `chat_cowork_unified`, which you can filter to with `products[]`. The values `chat` and `cowork` still work, but they cover members who lacked the unified experience when the usage occurred.
3. For a headcount, read the overall active users figure. Summing products overcounts, because one person may be active in several.

**Checking in the dashboard:** Admins who can view analytics have a Chat and Cowork unified page under Apps that shows daily active users. The option is also selectable in the Total spend, Spend by model, Active users, and Active members charts.

**If the unified numbers look empty or low:** Allow up to two days for new activity to appear. The page exists for every organization that is able to turn the experience on, so seeing it does not prove the experience is on. The Top connectors and Top skills cards do not include unified activity yet.